More useful results come from Claude Cowork when the user explains what the output is needed for rather than only what to produce. Vagueness on that point is the second mistake people make, following the first mistake of underestimating scope. As for checking the work, familiar tasks get a looser review while novel or high-stakes tasks keep theirs. These views, summed up as "Trust is task-dependent," belong to Zapier AI Automation Engineer Larisa Cavallaro, speaking in Anthropic's customer Q&A.